An open-source project's refactoring agent runs entirely on Claude Opus 5.5, and a contributor proposes pairing it with a second model. Nobody knows which arrangements have been tested.

Anthropic measured a second model in two shapes, the advisor pattern and the orchestrator pattern, and its webinar "Building on the Claude Platform" walks through both. These multimodel strategies are tradeoffs, and they are narrower levers than prompt caching.

One orchestrator measurement ran October 21 to 23, 2026 on Claude Managed Agents, over 134 coding tasks. Claude Opus 5.5 at `medium`, given a delegation prompt and Claude Haiku 5.5 subagents at `medium`, cost 32% less than Claude Opus 5.5 alone at `medium` and passed 4.2 percentage points fewer attempts. Part of that loss came from the evaluation's own rules. The result was neither above nor below a calculated split of tasks between `low` and `medium` effort.